**Q: The travel and telecom demos in commerce-agents look pretty realistic. Are those real retailers' catalogs and real customers?**

They are not. Every company, brand, product and person in the anthropics/commerce-agents repository is fictional. The only company that appears is ACME, which is made up, and the travel example, for instance, goes by the name ACME Travel. The brands on the listings, the items for sale and the people you meet in the storefront and merchant portal demos were all invented for the repository, so none of them corresponds to an actual business, product or customer.